The Azure subscription, the Microsoft Entra tenant and the Claude Console each require their own permission before Azure workloads can federate with the Claude API:

- **Azure subscription:** assign managed identities, or configure Entra Workload Identity on Azure Kubernetes Service (AKS).
- **Microsoft Entra tenant:** create one app registration and its service principal, which serve as the shared Claude API audience.
- **Claude Console:** create service accounts, federation issuers and federation rules for your Anthropic organization.